**Paying less per token without relearning the API**

For Messages API code on Claude Fable 5.1, which costs $10 USD input and $50 USD output per million tokens, a successor charges $8 USD and $40 USD. Thinking stays adaptive and always on, forcing a tool call remains restricted, and the API surface and data retention requirement carry over. Four areas need review first: the prefix check on edited history, thinking blocks that Claude Fable 5.1 can't read, the earlier computer use tool outside Amazon Bedrock, and advisor pairing. That successor is Claude Fable 5.2, `claude-fable-5-2`.